On Monday morning a help desk technician gets the same ticket from twenty people: every message in Claude Desktop fails. The company runs Claude Desktop on 3P (third-party deployments), and the LLM gateway log shows HTTP 403 on requests carrying `tool-search-tool-2025-10-19`.

That header value belongs to MCP tool search, which loads MCP tool schemas on demand. What happens when a gateway refuses its request shape depends on the status code:

- **HTTP 400 or 422**: the session sends the request again without tool search.
- **Any other status, such as HTTP 403**: each message fails.

In the second case there are two steps to recover. The administrator sets `toolSearchEnabled` to `false`, and users quit and reopen Claude Desktop. Messages keep failing until both are done, so the technician's reply to the tickets has to include the restart.